At a small logistics software company, five engineers have spent a week arguing over which Claude model should summarize shipment notes. Each has tried a few prompts by hand, and each has a different favorite.

An eval settles the question with a number. As Claude Academy's Introduction to Evals course describes it, an eval is a test that models take, and it needs three things: realistic inputs, the answer you expect for each input, and a way to grade what each model returns. For this team, that means collecting real shipment notes, writing down what a correct result looks like for each one, and deciding how each answer will be checked. Every candidate Claude model then takes the same test. The team doesn't need a large project to begin, because a useful eval can start small.